**We run Claude Code on Amazon Bedrock and never set a survey rate. What rate applies, and how do I silence the survey for a single run?**

When the `feedbackSurveyRate` setting is unset, Claude Code normally uses the rate Anthropic sets remotely for its session quality survey. Amazon Bedrock, Google Cloud's Agent Platform, and Microsoft Foundry don't receive remote configuration, so on those platforms Claude Code falls back to its built-in rate of `0.005`. That number is the probability the survey appears when a session is eligible.

To suppress it for one session, set the environment variable `CLAUDE_CODE_DISABLE_FEEDBACK_SURVEY` to `1`. The variable wins whatever rate `feedbackSurveyRate` specifies. For a lasting change, set `feedbackSurveyRate` to `0` in any settings file.